**What's `claude.trackingSwitchedOn` doing in my Word file? I had Track Changes off.**

Claude for Word writes that value when it applies a batch of suggestions as tracked changes in a document that has Track Changes off. It stores a random identifier under that name, turns Track Changes on for those writes, and removes the value once Track Changes is back off.

The add-in also keeps a copy of the identifier in local storage, with the start time and the document's file path or URL if it has one. A copy that outlasts the batch has no time limit. It stays until the pane opens in a document holding the same identifier, or until a later such batch replaces it.